Every Friday, Kofi, a developer at a logistics firm, downloads his team's plugin collection from GitHub as a zip file and uploads it again, only to learn whether claude.ai would accept it. The repository is public, so the download step is unnecessary.

The Plugins API offers two validation endpoints, and the location of the plugin marketplace decides which one fits. A marketplace in a public GitHub repository is checked with Validate Plugin Marketplace Repository. A marketplace supplied as a `.zip` of its directory is checked with Validate Plugin Marketplace Archive (`POST /v1/organizations/plugin_marketplaces/validate_archive`). Kofi should switch to the repository endpoint and keep the archive endpoint for uploaded `.zip` files. The two share a limit of 10 requests per minute per organization.

The Plugins API is for Claude Enterprise organizations only; Claude Platform (Claude Console) organizations and organizations with HIPAA readiness enabled cannot use it.